**Q: We switched outside firms for trademarks and also registered marks in a new country. Where do those two updates go in the IP Counsel plugin's profile?**

They belong in two different sections of the map that `/ip-legal:customize` shows in the ip-legal plugin from Anthropic's claude-for-legal repository. The firm change goes under People, which covers IP counsel, outside firms by IP type, the enforcement escalation chain and the invention committee. The new country goes under Portfolio, which covers patent families, trademark classes, key marks, countries of registration and watch services. The skill tells Claude to handle one change at a time, so you would make these as two separate edits.